Before recommending an add-on to his lab, Tomasz, a university systems administrator, wants to see what comes inside it. His researchers work with BlueField cards, and their needs range from encryption code to first-time hardware setup.

He checks the NVIDIA DOCA plugin in the Claude marketplace, whose page has a "What's included" list. The skills named there include these six:

- doca-aes-gcm, for hands-on DOCA AES-GCM work
- doca-argp, for DOCA Arg Parser command-line work
- doca-argus, for deploying or operating the DOCA Argus Service
- doca-bare-metal-deployment, for running a DOCA-linked binary directly on the hardware
- doca-bench, for running `doca_bench` measurements
- doca-bf3-deployment, for BlueField-3 day-1 platform bring-up

Each skill addresses a different task, so Tomasz can match a researcher's job to a skill by name: the encryption code falls under doca-aes-gcm, and the first-time setup of a BlueField-3 falls under doca-bf3-deployment.